**Thinking of having my agent do everything inside containers. How far can I rely on `docker` in a Claude Managed Agents cloud sandbox?**

Be careful there: `docker` is among the development tools of cloud sandboxes in Claude Managed Agents (beta), but its availability is limited. Many tasks can run directly on the other pre-installed tools:

- **Version control and HTTP:** `git`, `curl`, `wget`
- **JSON and YAML:** `jq`, `yq`
- **Archives:** `tar`, `zip`, `unzip`
- **Builds and search:** `make`, `cmake`, `rg` (ripgrep)
- **Text:** `sed`, `awk`, `grep`, `diff`, `patch`
- **Editors and terminal:** `vim`, `nano`, `tmux`

This list holds for `cloud` environments, not for self-hosted sandboxes, whose tools come from your worker.